**Q: I assumed an `agent.message` event would carry its words in `$event->text`. That's not working for my Claude Managed Agents session (PHP SDK). What am I missing?**

There's one more level. An `agent.message` event holds a list of content blocks in `$event->content`, and the text lives on each block. Check that a block's `type` is `'text'` before you read `$block->text`:

```php
if ($event->type === 'agent.message') {
    array_walk(
        $event->content,
        static fn($block) => $block->type === 'text' ? print($block->text) : null,
    );
}
```

The callback runs once per block, prints the text blocks, and skips any block of another type. `$event` is an item from the `foreach` over the stream that `$client->beta->sessions->events->streamStream()` returns.